**I maintain one PDF helper that calls Claude on several clouds. Which ones restrict how the file is supplied?**

A PDF `document` block can have a URL, base64 data, or a Files API `file_id` as its source, and four platform entries narrow that choice:

| Platform | Restriction |
| --- | --- |
| Amazon Bedrock | Base64 sources only |
| Amazon Bedrock (bedrock-runtime) | Base64 sources only |
| Claude Models on Google Cloud (Google managed) | Base64 sources only |
| Microsoft Foundry | `file_id` sources need a Hosted on Anthropic deployment |

For the first three, your helper has to encode the PDF and send the data inside the request, since neither a link nor a `file_id` is accepted there. On Foundry, confirm that the deployment is Hosted on Anthropic before taking the `file_id` path.